Consider three jobs for Claude: a simple subagent step, an agent that must weigh speed against cost and performance, and a difficult coding problem involving complex reasoning. As a general rule, the first suits `low`, the second suits `medium`, and the third suits `high`, which also serves agentic tasks. A particular model's recommended levels override that rule wherever the two disagree. All three values are levels of the effort parameter, Claude Platform's setting for token spending.